**Q: Does everything the agent does just show up as text in the assistant-ui Managed Agents quickstart?**

No, because a Claude Managed Agents session's event log carries more than text, and Anthropic's assistant-ui quickstart gives structured events their own rendering:

- An `agent.message` event renders as streamed text.
- A `web_search` result is a structured list of sources, so it renders as source cards.
- An `edit` is an `old_string`/`new_string` pair, so it renders as a diff.
- A call to a tool with the `always_ask` permission policy means the session has stopped and is waiting for a click, so it renders as assistant-ui's approval gate.